The `tools` array is sent alongside the user message in the request that opens a Claude API tool-use exchange. In Anthropic's "Build a tool-using agent" tutorial, every entry has a `name`, a `description` and an `input_schema`, which is a JSON Schema object describing the arguments Claude should pass. One entry from the Python version:

```python
tools = [
    {
        "name": "list_calendar_events",
        "description": "List all calendar events on a given date.",
        "input_schema": {
            "type": "object",
            "properties": {
                "date": {"type": "string", "format": "date"},
            },
            "required": ["date"],
        },
    },
]
```